**Stream or poll: choosing how to read session events without an SDK**

Developers working with cURL can learn what happened in a Claude Managed Agents session (beta) in two ways. They can receive events as a server-sent events (SSE) stream, or they can ask for the session's events with GET requests. Polling uses the URL ending in `/events`, and streaming adds `/stream` to that URL and `-N` to the command:

```bash
HEADERS=(
  -H "Content-Type: application/json"
  -H "x-api-key: $ANTHROPIC_API_KEY"
  -H "anthropic-version: 2026-10-21"
  -H "anthropic-beta: managed-agents-2026-04-01"
)

curl https://api.anthropic.com/v1/sessions/$SESSION_ID/events "${HEADERS[@]}"
curl -N https://api.anthropic.com/v1/sessions/$SESSION_ID/events/stream "${HEADERS[@]}"
```